**Shell metacharacters and missing vendored paths**

No string field under a marketplace entry's `source` may contain shell metacharacters when a Claude plugin marketplace is checked by the `validate-plugins` GitHub action from anthropics/claude-plugins-community; that rule is invariant I9. A separate check looks at vendored plugins and confirms that the `source` path exists and holds a `.claude-plugin/plugin.json` file. That second check is invariant I8, which is reported at WARN level unless the `warn-invariants` input is changed from its default.